**Is thumbs down the only way to flag content from Claude to Anthropic?**

It isn't. Clicking "thumbs down" on one of Claude's responses starts a report from within Claude, but Anthropic also provides additional options for reporting content. You can reach them through a link in the Claude Help Center article "Report a Concern: Australian DIS Standard compliance" (DIS Standard means Digital Industry Standard). Open that article, go to the part headed "How to report content to us", and follow the link to the additional reporting options. The same part has a further link for complaints about harmful material or other aspects of the online safety standards.